The web fetch tool works from specific URLs. It fetches each address, reads the content there, and adds that live web content to Claude's context, the material Claude has available while producing a response. On Claude Platform it is a server tool, which means the Claude API runs it and the application does not handle execution. Its basic version is `web_fetch_20250910`. One caution applies: website publishers might retain any parameters passed in the URL when Claude fetches content from their site.